**New to the Admin API. How can I print everyone who belongs to one of our Claude Enterprise groups, and what do I get for each person?**

Use `GET /v1/organizations/rbac_groups/{rbac_group_id}/members` with an Enterprise Admin API key that has the `read:rbac_groups` scope. Entries are ordered oldest first. In the Python SDK you iterate over the result:

```python
client = anthropic.Anthropic()

for member in client.beta.organization.rbac_groups.members.list(
    "rbac_group_01UvWxYzAbCdEfGhIjKlMn", limit=100
):
    print(f"{member.user_id}: {member.email}")
```

Every entry has `type: "rbac_group_member"` along with `rbac_group_id`, `user_id`, `email` and `created_at`. The `user_id` is the value that the add-member and remove-member endpoints use to identify a person. This endpoint is for Claude Enterprise (claude.ai) organizations only.